The linked workspace, a workspace linked to a customer's user profile on Claude Platform, keeps its customer-held bucket and any key attached even after the customer's traffic has moved off Enterprise Frontier Safeguards (EFS). The bucket is detached when the workspace is archived, an action that can't be undone. Where a bucket was attached, the API then refuses to delete the user profile until 3 hours have gone by.